Kwame, a site reliability engineer, has a compiled program linked against DOCA and wants to run it straight on the machine. He has no plan to package it in a container or to involve a kubelet.

Within the NVIDIA DOCA plugin in the Claude marketplace, the skill for this case is doca-bare-metal-deployment. Its listing says that it covers running a DOCA-linked binary directly on the hardware, with no container or kubelet. Two placements are named. One is host x86 with a BlueField NIC connected over PCIe. The other is bare-metal on BlueField Arm. Kwame's server is an x86 host with a BlueField NIC over PCIe, so his setup is the first placement; a colleague who runs the binary on BlueField Arm itself falls under the second. The listing names launching among the tasks the skill is for.